Sending a scheduled brief, or any other message that the bot starts on its own, requires a push-capable Chat SDK adapter such as Slack, Telegram or WhatsApp. The browser surface of the Chat SDK × Claude Managed Agents quickstart cannot do it. Output there is possible only while a request is being answered, a limit of the Chat SDK web adapter in its v1 form.